A fourth-year graduate student has decided that her yeast project is about understanding a fundamental process rather than building a tool, yet every audience she meets seems to judge it by a different yardstick. Guidance for her problem appears in Anthropic's knowledge-work-plugins repository on GitHub, where the bio-research plugin's scientific-problem-selection skill includes "Skill 3: Optimization Function Selection". An optimization function here means the framework by which a project should be evaluated, such as basic science, technology or application. Phase 9 of that skill, Communication Strategy, starts once the framework is selected and explains how to lead with it in four settings: talks, papers, grants, and conversations with a PI (principal investigator) or committee. The skill's reasoning is that "value is in the eye of a belief system", so the framework has to be stated and put first.